Server-side backward compatibility with the deprecated HTTP+SSE transport (Model Context Protocol version 2024-11-05) means running old and new endpoints side by side. As described in MCP revision 2026-07-28, a server that wants to support older clients should continue to host both the Server-Sent Events (SSE) endpoint and the POST endpoint of the old transport, alongside the MCP endpoint defined for Streamable HTTP. Merging the old POST endpoint with the new MCP endpoint is possible, though it may introduce unneeded complexity.